Private Equity is a plugin listed in the Claude marketplace on claude.com. Its listing summarizes it as "Private equity deal sourcing and workflow tools: company discovery, CRM integration, and founder outreach." Those three named capabilities cover finding companies, connecting to a CRM (customer relationship management system), and contacting the founders of those companies. The listing is at https://claude.com/marketplace/plugins/private-equity.